**bioRxiv / medRxiv connector for Claude**

The bioRxiv / medRxiv connector gives Claude access to the bioRxiv and medRxiv preprint servers. As part of Claude for Life Sciences, it enables researchers to search, retrieve and analyze scientific manuscripts in the biological and health sciences. These manuscripts are preprints: they have not been peer-reviewed, and they are available before formal journal publication.